**`#[tokio::main]`, `Client::from_env()` and `MessageParam::user()` in a Claude Rust program**

`#[tokio::main]` marks the asynchronous entry point of a program built on the Claude Rust SDK, and `main` returns `anthropic::Result<()>`. Inside it, `Client::from_env()?` supplies the client and `MessageParam::user(prompt)` creates the user turn. The imports below cover a structured outputs request, where a raw JSON schema shapes Claude's response.

```rust
use anthropic::{
    Client,
    types::messages::{JsonOutputFormat, MessageCreateParams, MessageParam, Model, OutputConfig},
};
use serde_json::{Value, json};

#[tokio::main]
async fn main() -> anthropic::Result<()> {
    let client = Client::from_env()?;
    let prompt = "Extract the key information from this email: ...";
    let question = MessageParam::user(prompt);
    // build the format and params, then send the request
    Ok(())
}
```